Trivia questions for a mobile quiz game are written by Claude Haiku 5.5, and a few science prompts come back declined. The developer wants a second model to answer them and is weighing the three usual ways to do so.

Only two work for Haiku 5.5. Client-side fallback is one setting on the SDK client; it is in beta, and each retry is another request. The alternative is the game's own retry code. Server-side fallback, where the API retries inside one request, doesn't work for this model. A Haiku 5.5 refusal also has no fallback credit, the credit that otherwise avoids paying for a second cache write.

An own retry in the Python SDK, where `other_model` and `messages` are the game's variables:

```python
response = client.messages.create(
    model="claude-haiku-5-5", max_tokens=1024, messages=messages
)
if response.stop_reason == "refusal":
    response = client.messages.create(
        model=other_model, max_tokens=1024, messages=messages
    )
```